A research nurse has a folder of free-text visit notes and wants them turned into tidy columns, with every entry traceable to the exact words a clinician wrote. The clinical-note-extract skill addresses this. It belongs to Anthropic's Claude for Healthcare plugin, in the GitHub repository anthropics/healthcare, and performs structured extraction from clinical notes with span-level provenance (each value points to its verbatim text) and null-safety (missing values are recorded as nulls, never guessed). She installs the plugin with:

```
/plugin marketplace add anthropics/healthcare
/plugin install healthcare@healthcare
```

The whole plugin is experimental and provided as-is for evaluation against test or sandbox systems. It is not validated for clinical use, is not a medical device, and should not drive patient-care or coverage decisions without qualified human review.